Cultural context is one of the considerations Anthropic lists for developers working with multilingual content in Claude. The reasoning is that effective communication often needs cultural and regional awareness, which goes beyond pure translation. This practice stands alongside two others, stating languages clearly and using native scripts. Anthropic's general prompt engineering guidance also applies and can further improve the quality of Claude's multilingual output.